A backend developer clicks through Zoom's consent page and is returned to his chat demo as planned, but the app has no token to work with. The round trip seemed fine, so he is unsure where to look.

The Team Chat runbook in the partner-built Zoom plugin, in the anthropics/knowledge-work-plugins repository, narrows the search. If the user OAuth callback returns but the token is missing, the focus should be on `state` validation and the persistence path.

Both are steps in the in-app flow that the runbook describes. The backend generates the authorize URL with `state`, and the callback validates `state` and exchanges the `code` server-side. The token is then stored where the UI expects it, which may be a session, a database, or local storage for a demo. He checks whether validation passes and whether the token is saved where his page reads it.